**Q: How do I stop plugin suggestions in cloud sessions? We also use managed settings.**

Deny two tools with permission rules: `SearchPlugins` and `SuggestPluginInstall`. If your Claude Code cloud session reads the repository's `.claude/settings.json`, commit this to it:

```json
{
  "permissions": {
    "deny": ["SearchPlugins", "SuggestPluginInstall"]
  }
}
```

Your managed settings matter here. When the managed settings applying to the session set `allowManagedPermissionRulesOnly`, Claude Code disregards every permission rule in the repository file, these two deny entries included. The rules then belong in the managed settings. For other setups, such as a session with several repositories or a cloud thread in a project, check which settings actually reach the session.